Priya builds Model Context Protocol (MCP) integrations for a logistics company. She keeps hearing that the tool her team uses to examine MCP servers is being rebuilt, and she wants to know who is doing the work and why before she plans next year's tooling.

The group she is looking for is the Inspector V2 Working Group, a Working Group of the MCP community. It is building Inspector V2, a new web-based MCP inspector. The project is a ground-up redesign with two stated goals: maintainability and reliability. The work lives in the `modelcontextprotocol/inspector` repository, so Priya can watch that repository to follow progress, and she can join `#inspector-v2-wg` on the MCP Discord, the group's primary channel, to ask questions.